**Q: I assumed Claude would clean up the obvious problems itself during a month-end close, like deleting a duplicate entry. Doesn't the close-month skill do that?**

It doesn't. The close-month skill in Anthropic's small-business plugin tells Claude not to auto-fix a flagged item, which means an uncategorized transaction, a suspicious duplicate, or a missing receipt found during reconciliation. The instruction is to show the gap, recommend the action, and wait for the owner. Suspected duplicates get a specific rule of their own: Claude is told not to delete one without explicit confirmation, and to show both records side by side.